**How do I control PR Steward merging the base branch into mine?**

*I've run feature branches for years, and I only want the base merged in when there's an actual conflict.*

Use the **Update your branch from the base** setting. Go to **PR Steward** in **Settings > Code** on claude.ai and select **Customize**. The setting decides when PR Steward, the agent that works on GitHub pull requests you open, merges the base branch into yours. Its three values are **When it falls behind**, **Only on conflicts**, and **Never**, and **Only on conflicts** matches what you describe.

You can set it while the **Failing CI and merge conflicts** toggle is on. The change takes effect on later starts, because PR Steward reads your settings when it starts on a pull request.